Tseha (Tseha.io) provides an organization's development standards to Claude. Its Claude marketplace listing breaks these standards into three parts: the organization's coding conventions, its project structure and its framework-specific rules. Development standards are one of five kinds of information that Tseha lists, next to components, design tokens, package definitions and component updates.